After a warehouse reorganisation, Dmitri must edit some of his company's Zoom Phone common areas, give others a new pin code and remove two that no longer exist. He is filling in the permission list for the app that will make these changes.

The partner-built Zoom plugin in anthropics/knowledge-work-plugins includes a granular scopes reference, which matches Zoom API endpoints to OAuth scopes, the permission strings an app asks for. According to that reference, "Update common area" and "Update common area pin code" share one scope, while "Delete a common area" has another:

```
phone:update:common_area:admin
phone:update:common_area:master
phone:delete:common_area:admin
phone:delete:common_area:master
```

No separate pin code scope appears in the Common Areas table. Dmitri's edits and pin changes both fall under `phone:update:common_area`, and the removals need `phone:delete:common_area`, each in an `:admin` or `:master` variant.